**Why you can't switch hooks to your own copy of a Claude Code plugin**

The usual fix for left-out hooks in Claude Code is to disable the same-named plugin whose hooks are running and then reload. One case blocks that fix: the running copy can't be disabled, and your own copy's hooks remain inactive while the two are installed together. This happens when the copy holding the name is enabled through your organization's managed settings.